Why is reasoning output still in the response? An accountant-turned-developer asks this about an expense-reconciliation agent on Claude Sonnet 5.5, and has written a filter that drops the unexpected blocks before the next request. The agent's requests to the Claude API include:

```json
"thinking": {"type": "between_tools"}
```

The setting is working. With `between_tools`, Claude Sonnet 5.5 does not think before responding. It does write short notes between tool calls, and these notes are called progress updates. They arrive as `thinking` blocks containing summary text, so their presence is expected even with thinking off.

The filter should go. The agent sends those `thinking` blocks back unchanged along with the rest of the turn, without editing or removing them. On Claude Sonnet 5.5, `between_tools` works at `high` effort or lower.